An engineer at a logistics firm keeps sensor readings in InfluxDB, application logs in Elasticsearch and cloud metrics in CloudWatch. She wants to query all three through Grafana and needs the right fields for each.

Grafana's `POST /api/ds/query` takes a `queries` array in which every entry adds fields specific to its datasource type. The grafana-api skill reference in Anthropic's claude-tag-plugins repository gives these shapes:

- `influxdb` uses `query` (InfluxQL) or `rawQuery`. Flux uses `query` with `queryType: "flux"`.
- `elasticsearch` uses `query` (Lucene), `bucketAggs`, `metrics` and `timeField`.
- `cloudwatch` uses `namespace`, `metricName`, `dimensions`, `statistic`, `region` and `queryMode`.

The name `query` holds a different language in each case: InfluxQL or Flux for InfluxDB, and Lucene for Elasticsearch. Her sensor query is written in Flux, so she sets `queryType: "flux"` on that entry.